**Why a colleague lost access to an organization-wide Claude project**

A member of a Claude Team or Enterprise organization may find that a classic project they could once open is gone, if their only access came from the project being public to the organization. This happens when "Public projects" is switched off for the organization, which converts every existing public project to private. Re-enabling sharing afterward does not reverse the conversion; the projects stay private.